The renewal-tracker skill in Anthropic's commercial-legal plugin (claude-for-legal repository) defines its urgency bands for contract cancel-by deadlines as half-open intervals, which means every deadline lives in exactly one band. The boundary days 14, 45 and 90 each belong to a single band, never two: the bands run 0–13, 14–44 and 45–89 days. The skill's stated reason is that an off-by-one error here would put the most urgent items into a less urgent bucket.